**My worker finished the job ten minutes ago, so the call is no longer "running," right?**
*The output is saved in our queue, but I haven't sent it to Claude yet.*

The call is still running as far as the Claude Messages API is concerned. With async tools, an async call is a call whose first result, the one in the `user` message right after the call, is a `tool_result` block with `status: "running"`. It stays running until its final result is in `messages`. A final result is any `tool_result` block other than a running one. The API reads a call's state only from the conversation, so output sitting in your queue changes nothing until you send it as the final result.